A data analyst rents an online workspace from a hosting company and finds Claude Code already installed there. She pays for Claude Max herself and would like to use it, but she has heard that outside apps aren't supposed to offer Claude logins and worries about breaking a rule.

She can sign in. Anthropic's credential restrictions don't prevent an end user from signing in to the unmodified Claude Code binary with their own Claude subscription. That includes a third-party platform hosting Claude Code under Anthropic's conditions for doing so: the host has agreed to the Commercial Terms of Service, runs the binary as published, and doesn't pay for, resell, or intermediate usage.

The prohibition she heard about applies to developers who offer Claude.ai login in their own applications or who collect and store Claude.ai credentials or session tokens. Her sign-in must complete through Anthropic's own flow.